**I'm new to Mac debugging. Someone told me to look in Safari's Develop menu to inspect the Claude Office add-in, but my Safari doesn't have that menu. Is there a setting that turns it on?**

Yes. Open Safari → Settings → Advanced and check *Show features for web developers*. That enables the Develop menu, which the debug command of Anthropic's claude-for-msft-365-install plugin counts as gate 2 of three for inspecting the Claude Office add-in on macOS with Safari Web Inspector. It is only one part of the setup. Gate 1 is the `OfficeWebAddinDeveloperExtras` setting for Excel, PowerPoint and Word, and gate 3, on macOS Sonoma and later, is turning Terminal on under System Settings → Privacy & Security → Developer Tools.